Rosa volunteers to sort incoming reports for a Model Context Protocol (MCP) SDK. Today's queue holds a crash report, a wish for a new helper and someone seeking more information. She isn't sure how to categorize them, or whether one report can sit in two categories.

MCP SDK repositories use a standard set of type labels, and each issue gets one:

| Label | Meaning |
| - | - |
| `bug` | Something isn't working |
| `enhancement` | Request for new feature |
| `question` | Further information requested |

Rosa marks the crash `bug`, the wish `enhancement` and the inquiry `question`. There is one exception: a repository that uses GitHub's native issue types satisfies this requirement without type labels. If her project already classifies issues that way, she doesn't need to add these three labels.